**Questions and answers: timing and edits for Claude Code's synced skills**

A synced skill is one that Claude Code downloads from your claude.ai account. Terminal sessions sync on v2.1.273 or later.

*I ran `/login` a minute ago. Why has nothing synced?*
Signing in during a session does not start the sync. Restart Claude Code and syncing begins.

*I added a skill on claude.ai, and my non-interactive run ignored it. Is it lost?*
No. A short non-interactive run can end before a newly added skill finishes downloading, and a later session picks it up. If the machine has never synced your skills, set `CLAUDE_CODE_SYNC_SKILLS` to `1`, which makes the run hold its answer until it has the skill list.

*Claude fixed a typo in a file under `~/.claude/skills/synced/`. Will claude.ai get the fix?*
It will not. Sync goes in one direction, because Claude Code downloads these skills and never uploads them. The change stays out of your account whether you or Claude made it, and a later sync can overwrite or remove it.

*Where should the fix go?*
Update the skill on claude.ai. The next sync downloads the new version.

*The files are on my disk. Are they handled like my own skills?*
Not entirely. A skill in a local skills location is a file you wrote on the machine where the session runs, whereas a synced skill comes down from the account. Claude Code therefore applies rules to synced skills that it does not apply to the locally stored ones.